Claude's messages to a session on another machine gained a new refusal condition in Claude Code 2.1.326, released November 16, 2026. They were refused when your own session used an API key, an auth token, a profile or workload identity beside a saved claude.ai login. The condition concerned the credentials of your session, the one from which Claude sent the message.